**Q: I thought a Claude Code watch ran until I closed the session, but mine quit after a few minutes. Bug?**

That's expected. Every watch that Claude starts with the Monitor tool, Claude Code's background watcher, has a deadline:

* 5 minutes by default
* 30 minutes at most
* 10 minutes at most in a non-interactive run given a single prompt with `-p`

When the deadline arrives, the watch ends and Claude gets one notice. Claude can then start the watch again if it's still needed, so following a job that outlasts the deadline takes more than one watch.